The `reseal` command, run as `cma-server reseal`, makes stored credentials work again in a self-hosted Claude Managed Agents deployment that ran 0.14.0 or earlier without an encryption key. Run it after the upgrade:

```bash
cma-server reseal
```

Setting `CMA_STORE__CREDENTIALS_ENCRYPTION_KEY`, one of the database settings, lets the server start, but the credentials that were already stored stay unusable until this command has run.